Vuetify MCP, the official hosted Model Context Protocol (MCP) server for the Vuetify ecosystem, gives MCP clients live, queryable access to Vuetify material. According to its Claude marketplace listing, those clients include Claude, Cursor, Grok and others. The material covers Vuetify 3/4 component and directive APIs, installation and feature guides, FAQs, release notes, v3→v4 upgrade guidance, and the composable/component surface of Vuetify0, which is headless.